Suppose a team has an unattended job and a human administrator, and both need a token to manage the team's Claude Console organization. If the job runs on a platform with an identity provider, an admin sets up a federation rule for it, and the job obtains its token through Workload Identity Federation. The administrator instead signs in from a terminal with the `ant` CLI, a sign-in that only someone with the admin role can perform. Either path yields an access token with the `org:admin` scope.